The thinking type in the Claude API is the `type` value inside the `thinking` parameter, such as `"adaptive"` or, on models that accept it, `"disabled"`. Besides controlling thinking, it affects the prompt cache. Changing the thinking type from one request to another makes cached messages miss, so the later request gets no cache hit on them.